**Q: Installed Claude, using Outlook in the browser. Where's the button, and can I stop digging through menus for it?**

In Outlook on the web, open or select a message first. Then select Apps on the message's action bar, or More apps on the ribbon, and select Claude. New Outlook on Windows works the same way for Claude for Outlook.

To keep the button within reach, select More apps on the ribbon, right-click Claude, and select Pin. Claude then stays on both the ribbon and the action bar. This Pin command only keeps the button visible. Keeping the Claude pane open as you move between emails is a separate setting, the pin icon at the top of the pane.